A team building a recipe-planning app on Claude already has a key in Google Cloud KMS and would rather not create another one to encrypt its Claude data.

A new key isn't required. Customer-managed encryption keys (CMEK), the Claude feature for protecting data with your own key, accept a Cloud KMS key that you already have. The preparation has two stages, in this order:

1. Add the label `anthropic-org-<ORGANIZATION_UUID>` with the value `true`, using the Anthropic organization ID in lowercase. Verification fails without it.
2. Grant Anthropic's service account two roles on the key itself: `roles/cloudkms.cryptoKeyEncrypterDecrypter` and `roles/cloudkms.viewer`.

The service account is:

```text
anthropic-cmek-client-us@gcp-anthropic-cmek-clients.iam.gserviceaccount.com
```

Use only that address, never one sent by email or chat. The steps for creating a key ring and a key are skipped. The team then copies the key's full resource name for whoever adds the key in Claude.